**Q: I've built plenty of orchestrator-and-worker systems. Isn't Anthropic's advisor strategy just that same sub-agent setup under a new name?**

It is the inverse of that setup. In the common sub-agent pattern, a larger orchestrator model decomposes the work and delegates pieces to smaller worker models. The advisor strategy, which Anthropic described on April 9, 2026, puts a smaller, more cost-effective model in charge instead. That model, Sonnet or Haiku, is called the executor; it drives the task and escalates to Opus, the advisor, when it needs guidance. There is no decomposition step, no worker pool and no orchestration logic. The cost profile follows from this design: frontier-level reasoning applies only when the executor needs it, and the rest of the run stays at executor-level cost.